A developer is writing a warehouse tool in Java that reads packing slips. She models the quantities as a map from product code to count, and the Claude SDK raises an error. A colleague trying the same shape in Ruby gets an error from that SDK too.

This is how the Claude Java and Ruby SDKs treat structured outputs, the Claude API feature that makes a response follow a JSON schema. Every key of an object has to be listed, because `additionalProperties` must be `false`. A map, dictionary, or record type lists no keys, so these two SDKs raise an error. The Python and TypeScript SDKs differ: they send an object with empty `properties`, for which Claude can only return `{}`.

Product codes aren't known ahead of time, so she replaces the map with an array whose items each have a `key` and a `value`.